**Retiring the client-side trimming code**

A platform engineer maintains code that counts tokens and strips old tool output before each request to the Claude API. He would like the server to do it.

The `clear_tool_uses_20250919` context edit provides tool-result clearing natively. It handles token counting and triggering server-side and preserves the pairing of `tool_use` and `tool_result` blocks. It also lets specific tools be exempted from clearing, which is useful when the memory tool is active too. An example in Python uses the `context-management-2025-06-27` beta:

```python
betas=["context-management-2025-06-27"],
context_management={
    "edits": [{
        "type": "clear_tool_uses_20250919",
        "trigger": {"type": "input_tokens", "value": 30_000},
        "keep": {"type": "tool_uses", "value": 4},
        "clear_at_least": {"type": "input_tokens", "value": 10_000},
    }]
},
```

Old results are dropped whenever context climbs past 30,000 input tokens, and the four most recent survive each clearing.